Two background jobs at a wedding-planning app often end within the same second, yet the developer's collector hands Claude only one result per pass. It also breaks when nothing has ended.

Anthropic's Python example for async tools on the Claude Messages API handles both cases in `take_finished(seconds)`. The `running` dict maps each `tool_use_id` to a future. The helper begins like this:

```python
def take_finished(seconds: float) -> list[ToolResultBlockParam]:
    futures.wait(running.values(), timeout=seconds, return_when=futures.FIRST_COMPLETED)
    results: list[ToolResultBlockParam] = []
    for tool_use_id, future in list(running.items()):
        if not future.done():
            continue
```

The wait ends when the first call completes or when `seconds` have passed, whichever comes first. The `for` loop then visits every running call, passes over the unfinished ones and builds a final `tool_result` for each finished one. The returned list may therefore hold several results, or be empty after a timeout, and the calling code should handle both.